**Q: Reviewing a teammate's change to our Claude Managed Agents environment. They added `arxiv.org` to `allowed_hosts` with the comment "only affects web_fetch, since that runs on Anthropic's side." Is the comment accurate?**

Half of it is. `web_fetch` and `web_search` do run on Anthropic's servers, and with `limited` networking they need a host in the environment's `allowed_hosts` before they can return anything from it. The "only" is wrong, though. A host added to `allowed_hosts` for the web tools is open to the sandbox too, so the change lets the sandbox itself reach `arxiv.org`. Review the entry as a grant to both. The lists that apply to a single web tool are `allowed_domains` and `blocked_domains`, set on that tool's `configs` entry in `agent_toolset_20260401`.